**Our agent still runs on Claude Opus 4.5, with Claude Haiku 4.5 for small jobs. We use Google-managed Claude on Google Cloud and might move to Foundry hosted on Anthropic. Can those older models reason partway through a tool loop?**

They can, with beta status. On both Claude Models on Google Cloud (Google managed) and Microsoft Foundry (hosted on Anthropic), interleaved thinking, meaning thinking between tool calls, is in beta through the Messages API for Claude Opus 4.5 and Claude Haiku 4.5. Moving from one of these platforms to the other leaves that status the same.

The beta has two requirements. These models interleave only with extended thinking, which is deprecated, and the request needs the beta header `interleaved-thinking-2025-05-14`.